**Q: Beyond having a pleasant personality, what practical strengths made Claude a fit for Hume AI's voice platform?**

Anthropic's Hume AI case study lists four. Claude's reliability in following complex prompts was crucial for Hume's diverse use cases. Its emotional intelligence, in the case study's words, "excelled at interpreting user expressions." The other two were its extensive context handling for long conversations and its built-in safety features, which reduced Hume's development overhead. These are the case study's claims about Claude in general and are not tied to a version; Claude 3.5 Sonnet is the one model it names, in feedback from users of EVI, Hume's voice-to-voice AI platform.